# Pre-save checklist: a Datadog connector for Claude Tag on the EU site

This checklist follows an admin (**Owner** role or **Claude Tag Admin** permission) giving Claude a Datadog key, so that it can read monitoring data from Slack through Claude Tag. The account in this case lives on Datadog's EU site.

- **Entry point.** At claude.ai/admin-settings/claude-tag, the **Claude's connectors** tab under **Claude's access** has an **Add** button that opens **Add a connector**. Search for Datadog and select it. A **Connected** label signals that Claude already holds a credential for it. Services missing from the list go through **Custom connector** at the bottom.
- **Credential.** The key comes from the dedicated service account created for Claude.
- **Host.** **Allowed websites**, on the form's **Advanced** tab, lists the hosts the credential may be sent to. A prefilled default may belong to another region, and a Datadog key works only on the account's own site. If the form shows `api.datadoghq.com`, overwrite it with `api.datadoghq.eu` so that the two do not sit side by side.
- **Wildcards.** One is allowed only as the leftmost label. `*.example.com` spans subdomains of any depth and excludes `example.com`. A lone `*` cannot be entered, because credentials are always tied to specific hosts. Credential-free access to any host through Agent Proxy is handled separately by Allow all hosts.
- **Test result.** Where a **Test connection** button exists, it can check the service's default host and ignore the one entered. A failure on a regional or self-hosted instance does not prove that the key is bad, and saving remains possible. Only the listed hosts receive the credential.
- **Finish.** Click **Connect**.